Before opening a pull request, a student contributor worries that she pasted her API key into a cell while experimenting and never removed it. The cookbook-audit skill in the anthropics/claude-cookbooks repository includes an automated check for this, run as the third step of an audit:

```
python3 validate_notebook.py <path>
```

Here `<path>` is the location of the notebook. The script catches technical issues and generates a markdown version for review. It also runs detect-secrets automatically, a scan for hardcoded API keys and credentials. That scan uses custom patterns defined in `scripts/detect-secrets/plugins.py` and checks against the baseline file at `scripts/detect-secrets/.secrets.baseline`. The skill's checklist lists "No hardcoded API keys" under code quality and notes that detect-secrets checks it automatically.